A retailer's product counsel signed off on an assessment for a new loyalty feature some days ago. He suspects it approved uses of data that the published policy never mentions, but he hasn't compared them line by line.

The sweep run by the policy-monitor skill, in the privacy-legal plugin of Anthropic's claude-for-legal repository, makes that comparison for saved PIAs (Privacy Impact Assessments). From each PIA it extracts the data categories processed, the purposes, the third parties and subprocessors involved, the retention periods, the implications for user rights, and any conditions placed on the processing. It then flags anything in that list that is not present in the current privacy policy commitments. The skill exists because practice tends to move forward while policy stays behind, as when a PIA approves a new data category.